Rafael's company runs the Claude add-in for Excel and PowerPoint against Amazon Bedrock, so staff never sign in through Claude.ai. A colleague told him to redirect traces in the Claude.ai admin console, and he is unsure how that could apply to his setup.

That console route is for Claude Enterprise (OAuth) organizations. Direct provider deployments of Office agents (Amazon Bedrock, Google Vertex AI, or a gateway) authenticate against their own model provider, and they supply the custom OpenTelemetry collector through one of three channels: a manifest URL parameter, an Azure Entra ID directory extension, or a bootstrap endpoint response. All three use the same two keys, `otlp_endpoint` for the collector's base URL and the optional `otlp_headers` for authentication.

The manifest channel configures everyone who installs that manifest, while the Entra channel is per-user. These channels apply to Microsoft Office deployments only; Google Workspace add-ins are configured separately.